`resumption` is a beta option that the Anthropic TypeScript SDK gained in version 1.25.0, released on 2026-12-22. It lets a caller continue a response that stopped at a limit. Two steps are needed: send the `resumption-2026-10-08` beta, and enable `resumption`. The same release entry added server timeouts through `server_timeout_minutes`, a setting that controls how long the server works on a request.